# Inside `resized_size`: predicting the image Claude processes

The pixel coordinates that Claude returns refer to the image after the Claude API has shrunk it to fit the model's limits. A developer who performs that shrink before uploading holds the very image Claude processes, so boxes and points apply without conversion. This is the most reliable approach, and Anthropic's Python reference helper supplies the target size.

```python
import math


def count_image_tokens(width: int, height: int) -> int:
    return math.ceil(width / 28) * math.ceil(height / 28)


def resized_size(
    width: int,
    height: int,
    max_edge: int = 1568,
    max_tokens: int = 1568,
) -> tuple[int, int]:
    def fits(w: int, h: int) -> bool:
        return (
            math.ceil(w / 28) * 28 <= max_edge
            and math.ceil(h / 28) * 28 <= max_edge
            and count_image_tokens(w, h) <= max_tokens
        )

    if fits(width, height):
        return (width, height)
    if height > width:
        resized_h, resized_w = resized_size(height, width, max_edge, max_tokens)
        return (resized_w, resized_h)

    aspect_ratio = width / height
    lo, hi = 1, width  # lo always fits; hi never fits
    while lo + 1 < hi:
        mid = (lo + hi) // 2
        if fits(mid, max(round(mid / aspect_ratio), 1)):
            lo = mid
        else:
            hi = mid
    return (lo, max(round(lo / aspect_ratio), 1))


print(resized_size(1075, 1520))  # (924, 1307)
```

The inner `fits` test has three conditions. Each side, rounded up to a multiple of 28, must stay within `max_edge`, and the visual token count, one token for every 28×28 pixel patch, must stay within `max_tokens`. Dimensions that pass all three come back untouched. Anything larger goes to a binary search over the long edge, which settles on the biggest size that keeps the aspect ratio and still fits. Portrait images are swapped, solved and swapped back. The result is the size before padding.

The limits depend on the model's resolution tier, which has to be checked first. Both defaults of 1568 belong to the standard tier; a high-resolution-tier model takes `max_edge=2576` and `max_tokens=4784`.

The printed line is an A4 scan on the standard tier. The helper only computes dimensions, so an image library applies them; in Pillow the call is `image.resize(resized_size(*image.size))`.